**Q: There's no text box when I attest on our Security posture page, and it never asks me anything. We use CMEK, so shouldn't I be able to save an encrypted answer?**

Your organization may be unable to save comments, the written answers stored with attestations. In that case the Security posture page in claude.ai shows no comment box and requests no answer when someone attests to a control.

Certain data-handling settings can cause this, for example those of a HIPAA-ready Enterprise plan. Customer-managed encryption keys (CMEK) do not override such a setting: it applies even if you also use CMEK, and likewise if you use zero data retention (ZDR) for Claude Code.